**How the Zoom Windows Meeting SDK exposes audio**

The Zoom plugin, a partner-built Claude plugin in the anthropics/knowledge-work-plugins repository, includes an architecture guide for the Zoom Windows Meeting SDK. The guide demonstrates its pattern with audio mute and unmute, in three steps. First the developer reads the feature's header file. Next comes the event listener, a class whose methods receive callbacks. Last, the developer uses the feature by getting its controller, calling `SetEvent`, and calling the controller's methods.

For audio, the header to read is `SDK/x64/h/meeting_service_components/meeting_audio_interface.h`. Two interfaces are declared there. `IMeetingAudioCtrlEvent` is the event listener interface, and `IMeetingAudioController` is the controller interface, which carries the actions. The guide excerpts the controller like this:

```cpp
class IMeetingAudioController {
public:
    virtual SDKError SetEvent(IMeetingAudioCtrlEvent* pEvent) = 0;
    virtual SDKError JoinVoip() = 0;
    virtual SDKError MuteAudio(unsigned int userid, bool allowUnmuteBySelf = true) = 0;
    virtual SDKError UnMuteAudio(unsigned int userid) = 0;
    // ... more control methods
};
```

All four methods are pure virtual and return an `SDKError`. `MuteAudio` takes a user ID and an `allowUnmuteBySelf` flag that defaults to `true`, while `UnMuteAudio` takes only the user ID.

On the listener side, a C++ class subclasses `IMeetingAudioCtrlEvent` and has to implement every one of its pure virtual methods. The guide's example overrides `onUserAudioStatusChange(IList<IUserAudioStatus*>*)`, `onUserActiveAudioChange(IList<unsigned int>*)`, `onHostRequestStartAudio(IRequestStartAudioHandler*)` and `onMuteOnEntryStatusChange(bool bEnabled)`, and notes that other required methods must be implemented too. An instance of that subclass is what gets passed to `SetEvent`.